`allowed_hosts`, when sent in a Claude Tag credential update, overwrites the stored list, and `path_prefixes` behaves the same way. Adding a host therefore means sending the existing hosts along with the new one. The update also needs the secret in `auth`, since the credential will match requests that it didn't match before. Without the secret, the Claude Tag API (beta, Claude Enterprise organizations only) returns `400` with `credential_auth_required`.